Ninety days is the dividing line between two deadline states in the IP Counsel plugin's portfolio register: anything further out is `upcoming`, while an unfiled item inside that window is `due_soon`. Once the primary due date passes, the deadline is `overdue` within any grace window, and `grace` explicitly flags the surcharge-bearing grace period. If grace ends without action, the status is `lapsed` and the asset is effectively lost unless it can be revived. Completing the action this cycle gives `filed`. These six values are defined by the `/ip-legal:portfolio` skill in Anthropic's claude-for-legal repository.